A screenwriting tool makes many Claude calls per script. Once a crime script has been handed to a backup model after a refusal, the developer wants its later calls to go there directly, without affecting other users' scripts.

`BetaFallbackState`, part of client-side fallback (beta), does this. It records the position in the fallback list of the entry that took over, and any request sharing that state begins at that entry. In Python, on a client that has `BetaRefusalFallbackMiddleware`:

```python
state = BetaFallbackState()  # one per script
with state:
    ...  # Create a Message calls through the beta namespace
```

The usual scope is one state for each conversation. A wider scope also works when the requests should move together, such as all the chats about one script. TypeScript passes `new BetaFallbackState()` through the `fallbackState` request option.